An administrator who needs to change one property of an organization's CMEK external key config in the Claude API does not have to resend the whole object. Fields left out of the request body stay unchanged, so the request carries only what should differ. This partial-update behavior belongs to the beta Update External Key endpoint, which uses the POST method at the path `/v1/organizations/external_keys/{external_key_id}`. Some fields become locked: `geo` and `provider_config` cannot be changed after a workspace references the config.